Relocating a Claude Desktop session that runs over SSH or in WSL (Windows Subsystem for Linux) to a different folder became possible in the week of December 14–18, 2026, per Anthropic's changelog. The move is available for sessions without a worktree. A user either chooses Change folder… or types the command below.

```
/cd
```